**I've configured a remote MCP server in Claude Code but haven't signed in to it yet. Am I correct that no OAuth client gets registered until I do?**

Correct, starting with Claude Code 2.1.265. For remote MCP servers that need sign-in, Claude Code no longer registers an OAuth client with the server until you actually authenticate. A server you have configured but not yet signed in to gets no registration from Claude Code.

That version also brought an unrelated improvement for large repositories. Startup with `--worktree` was sped up, because the new worktree is checked out in parallel. The parallel checkout requires git 2.32+.